**Public email domains on Claude Team and Enterprise plans**

Public domains such as @gmail.com, @yahoo.com and @hotmail.com can be added as allowed email domains for members of a Claude Team or Enterprise organization. The exception is the account creator, who must use a business email address. Adding domains is done by Owners after the account is created, in organizations that are not using domain capture.